`medium` and `high` are two neighboring effort levels on Claude Fable 5.2, and effort sets how much the model thinks and spends per turn. `medium` suits interactive coding, chat, and everyday knowledge work. `high` suits hard coding, research, agentic work, and long unattended runs. The tradeoff is time: turns at `high` take noticeably longer to finish than turns at `medium`.